**Q: I'm writing an MCP client. How do I tell the server I'd like status updates on one particular request?**

Add a `progressToken` to that request's metadata. Under Model Context Protocol (MCP) version 2026-07-28, the metadata is the `_meta` object inside `params`, so the token's path is `params._meta.progressToken`:

```json
"params": {
  "_meta": {
    "progressToken": "abc123"
  }
}
```

The token belongs to the request it is attached to, and the server repeats it in any `notifications/progress` messages so your client can match an update to that request. The fragment above is trimmed: a real request must also carry the required `_meta` fields. Sending a token signals that you want updates, but the server is still allowed to send none.